**sec-default's ten code-loading variables**

On every build, Claude Code's built-in sec-default mod pins ten environment variables that can load code into a child process the engine starts. Pinning means that at `env.set` a caller in the `user` tier, a plugin a person installed, is refused by name when it sets or unsets the variable. The ten are:

```
LD_PRELOAD
LD_LIBRARY_PATH
LD_AUDIT
DYLD_INSERT_LIBRARIES
DYLD_LIBRARY_PATH
DYLD_FRAMEWORK_PATH
BASH_ENV
ENV
ZDOTDIR
NODE_OPTIONS
```